**Decision guide: matching a task to a Better Stack plugin tool**

The Better Stack plugin for Claude connects Claude to a user's Better Stack Uptime and Telemetry data. Its marketplace listing says the agent can then query logs and metrics, build dashboards, manage uptime monitors and respond to incidents, "all in natural language." The listing also names tools, which are the individual actions the plugin offers Claude. This guide sorts some of them by what their names refer to.

**If the task is building a dashboard,** three names mention one: `create_dashboard` for a new dashboard, `add_dashboard_section` for a section within it, and `add_chart_to_dashboard` for placing a chart on it.

**If the task concerns a chart itself,** the relevant names are `chart` and `chart_building_help`.

**If the task is an alert on a chart,** the listing has four names: `create_chart_alert`, `chart_alert`, `chart_alerts` and `chart_alert_help`.

**If the task is a new monitor or heartbeat,** look to `create_monitor` and `create_heartbeat`.

**If the task is a new metric expression,** the matching name is `create_metric_expression`.

**If the task is a new error issue or release,** the listing includes `create_error_issue` and `create_release`.

Because the plugin works through natural language, a user states the task in ordinary words. A request for a new dashboard with one section and one chart, for instance, corresponds by name to `create_dashboard`, `add_dashboard_section` and `add_chart_to_dashboard`.